Picture three workloads that all need the Claude API. The first runs on a virtual machine where SPIRE Agent issues it JWT-SVIDs, the signed tokens of the SPIFFE workload identity standard. The second is registered as a service application in Okta. The third is a pod in a self-managed Kubernetes cluster with a projected service account token. All three identity types are among those supported by a single Claude Platform feature, Workload Identity Federation (WIF), which authenticates workloads through short-lived identity tokens issued by their own identity provider.